**Can I pull 500 vaults in one request?**

*We have a few hundred vaults and I keep getting only 20 back from the Claude API's vault listing. Can I bump that to 500 and skip paging?*

You can raise it, though not that far. On the beta List Vaults endpoint (`GET /v1/vaults`), the optional `limit` query parameter sets the maximum number of vaults returned per page. It is an int32 number whose default is 20, which explains what you're seeing, and whose maximum is 100.

```bash
curl "https://api.anthropic.com/v1/vaults?limit=100" \
    -H 'anthropic-version: 2026-10-21' \
    -H 'anthropic-beta: managed-agents-2026-04-01' \
    -H "Authorization: Bearer $ANTHROPIC_API_KEY"
```

With more than 100 vaults you still need several requests, passing each response's `next_page` value as `page`.